**`claudeAiImport.automatic3pImport` and optional plugins (Claude Desktop v2.42304.0)**

The `claudeAiImport.automatic3pImport` setting for third-party (3P) deployments was widened in Claude Desktop v2.42304.0, released 2026-10-15. It began reinstalling, without asking, the optional plugins a user had switched on from any optional `allowedPluginMarketplaces` entry, whether GitHub, git, or a URL on any host, provided the source was the same in the old and new organization. Previously only the gateway or bootstrap origin qualified. Computers that had moved organizations before this version were covered too, at their first launch with it.